**One team here runs Claude on Microsoft Foundry and another on Amazon Bedrock. Can both rely on fine-grained tool streaming, or is it experimental on some clouds?**

Both teams can use it, and it is stable on every platform that supports it. Fine-grained tool streaming, which delivers a tool's input as Claude generates it without server-side buffering or JSON validation, is available on seven platforms:

- Claude API
- Amazon Bedrock
- Amazon Bedrock (bedrock-runtime)
- Claude Platform on AWS
- Claude Models on Google Cloud (Anthropic managed)
- Claude Models on Google Cloud (Google managed)
- Microsoft Foundry

To turn it on, set `eager_input_streaming` to `true` on each user-defined tool that needs it and enable streaming on the request.